**Q: If Claude keeps requesting MCP tools, does the Python tutorial client just run them forever?**

No, the loop has a ceiling. A Messages API response whose `stop_reason` is `tool_use` means Claude wants to call tools. The client in the Model Context Protocol (MCP) Python client tutorial runs those tools, sends back the results and loops again, but for no more than `MAX_TOOL_TURNS` rounds per query. The tutorial sets `MAX_TOOL_TURNS = 10`. The loop is written as `for turn in range(MAX_TOOL_TURNS + 1):`, and if Claude still asks for tools on the last pass, this check ends it:

```python
if turn == MAX_TOOL_TURNS:
    final_text.append(f"[Stopped after {MAX_TOOL_TURNS} tool-use turns]")
    break
```

`final_text` is the list of lines shown to the user. Change the constant to allow more or fewer rounds.